**`end_turn` at the close of a simple Managed Agents turn**

`end_turn` is the `type` inside the `stop_reason` object on the last event of a simple turn in Claude Managed Agents (beta `managed-agents-2026-04-01`). The server-sent events stream for such a turn runs in this order:

```
event: session.status_running
data: {"type":"session.status_running","id":"sevt_...","processed_at":"..."}

event: agent.message
data: {"type":"agent.message","id":"sevt_...","content":[{"type":"text","text":"I'll review..."}],"processed_at":"..."}

event: session.status_idle
data: {"type":"session.status_idle","id":"sevt_...","stop_reason":{"type":"end_turn"},"processed_at":"..."}
```

The agent's text arrives in the `content` blocks of `agent.message`. On the idle event, `stop_reason` is an object and not a plain string.